Every group that an organization onboards to Claude should get its own planned series of kickoff sessions, workshops tailored to specific roles, and office hours, according to Claude Academy's guidance for admins. The admin's job is to put these sessions in sequence cohort by cohort. Claude Academy refers to this part of a Claude rollout as running structured training.